**Briefing: the private-equity plugin in Claude for Financial Services**

*Scope.* The private-equity plugin is a bundle of ten skills in Anthropic's Claude for Financial Services repository, running from sourcing through portfolio operations. Each of the ten has a slash command that a user triggers explicitly.

*Sourcing and diligence.* The deal-sourcing skill (`/source`) discovers companies, checks the CRM and drafts founder outreach. Inbound teasers and Confidential Information Memorandums (CIMs) receive a quick pass/fail from deal-screening (`/screen-deal`). Diligence checklists organized by workstream come from dd-checklist (`/dd-checklist`), while dd-meeting-prep (`/dd-prep`) prepares the team for management presentations and expert calls.

*Analysis and committee work.* Running `/unit-economics` calls unit-economics, which covers annual recurring revenue (ARR) cohorts, lifetime value to customer acquisition cost (LTV/CAC), net retention and revenue quality. Sensitivity tables for internal rate of return and multiple on invested capital (IRR/MOIC) are the job of returns-analysis (`/returns`). The ic-memo skill (`/ic-memo`) drafts the investment committee memo.

*Portfolio operations.* Portfolio company KPIs and variances are tracked by portfolio-monitoring (`/portfolio`). Post-close 100-day plans and EBITDA bridges come from value-creation-plan (`/value-creation`). To assess a portfolio company's AI readiness, the plugin offers ai-readiness (`/ai-readiness`).

*Limits.* Nothing in the repository constitutes investment, legal, tax or accounting advice. Users are responsible for verifying outputs and for complying with the laws and regulations that apply to their firm.